**Claude Code 0.2.96 and the Claude Max subscription**

Claude Code 0.2.96, released on May 1, 2025, added a Claude Max subscription as a way to use Claude Code. The release note linked to https://claude.ai/upgrade. Support for a Claude Pro subscription came separately in version 1.0.11 on June 4, 2025, which also added the `/upgrade` command for smoother switching to Claude Max plans.